"Tool evaluation" is a September 2025 recipe from Anthropic in the Claude Cookbook, which is published at platform.claude.com/cookbook. It runs agent evaluations on tools, executing them in parallel and independently. The evaluations are drawn from evaluation task files. In the Cookbook's listing, the recipe falls under the Evals tag.